**How to turn on data sharing for Claude Opus 5.6 on Claude Models on Google Cloud (Google managed)**

Until data sharing is on, calls to `claude-opus-5-6` on the Google-managed offering fail with a 403 error, and the message contains `requires data sharing`. The exception is a project approved to use the model with zero data retention, which is exempt.

Know what you are agreeing to first. With data sharing on, Anthropic gains access to the prompts you send to Claude Opus 5.6 and to the model's responses. Anyone who needs zero data retention should keep the setting off and contact their Google Cloud or Anthropic account team.

1. Open Model Garden and consent to the Advanced AI Safety Addendum for your project.
2. Go to the Claude Opus 5.6 model card, click **Enable**, answer the questions, and accept the terms. Customers with a private offer do something different at this step: they accept the offer in Cloud Marketplace and enable the model's location with the `enableModel` API.
3. Send a `setPublisherModelConfig` request for `claude-opus-5-6`, once for every location you call, such as `global` or `us`. The request needs two fields:

| Field | Value |
| --- | --- |
| `publisherModelConfig.dataSharingEnabledProvider` | `ANTHROPIC` |
| `updateMask` | `dataSharingEnabledProvider` |

Don't omit `updateMask`. A request that lacks it overwrites the model's other settings, logging among them.

One more step applies to projects protected by VPC Service Controls, which blocks data sharing by default. For such a project, file a support case with Google Cloud to have data sharing allowed.